**A nightly sweep of every external plugin**

Reviewing all external entries of a plugin marketplace, and not only the ones that changed, calls for a full-sweep mode meant for nightly runs. The Claude-based scanner in the anthropics/claude-plugins-community repository has such a mode, and it stays off unless a workflow enables it. The control is the `scan-plugins` action's `scan-all-external` input: `scan-all-external: true` turns the sweep on, and the default value is `false`.